**Set Up Slack Channel: the confirmation with Slack**

The Set Up Slack Channel endpoint of the Claude beta API, `POST /v1/organizations/claude_tag/slack_channels`, runs a check before it sets a channel up for Claude Tag. Claude's Slack app asks Slack to confirm three things about the channel:

- it is in the workspace,
- it is not archived,
- it is visible to the app.

A channel that fails this confirmation returns 404.